**Which ID comes first when working on one service account in a workspace**

A cleanup script that Tomasz wrote keeps going after the wrong thing. He is retiring the account that an old build bot used, and he began each call with the workspace's ID because the workspace appears first in the URL.

In the Anthropic TypeScript SDK, `retrieve`, `update` and `remove` on `client.organization.workspaces.serviceAccounts` are called as `(serviceAccountID, { ...params })`. The first argument is the service account ID, not the workspace ID. All three target /v1/organizations/workspaces/{workspace_id}/service_accounts/{service_account_id}. `retrieve` uses GET and `update` uses POST, and each returns a `ServiceAccountWorkspaceMember`. `remove` uses DELETE and returns a `ServiceAccountRemoveResponse`.

```ts
// client is the Anthropic SDK client; each params object holds that request's parameters
const accounts = client.organization.workspaces.serviceAccounts;
const current = await accounts.retrieve(serviceAccountID, { ...retrieveParams });
const changed = await accounts.update(serviceAccountID, { ...updateParams });
const removed = await accounts.remove(serviceAccountID, { ...removeParams });
```